**`~/.claude.json`: what Claude Code does when it can't be parsed**

`~/.claude.json` holds Claude Code's global config options, and a parse failure there is reported as a Configuration error. The outcome depends on the situation:

- **Interactive session:** Claude Code asks whether to exit and fix the file, reset to the default configuration, or restore a backup. The restore choice depends on Claude Code finding a usable backup.
- **`claude -p`:** Claude Code exits by default.
- **Blank file with no backup to restore:** Claude Code starts with default settings.